**Q: Our proxy went down, and a local Code session in Claude Desktop on 3P reached hosts that our PAC script only sends through the proxy. How?**

A local Code session can run with no proxy when three conditions hold together:

1. The PAC (proxy auto-configuration) script answers with one proxy and `DIRECT` for both the inference endpoint and an ordinary website.
2. That proxy accepts no connection.
3. The inference endpoint accepts a direct connection.

The session then connects directly to every host, including the hosts your script sends only through the proxy. To keep Code sessions behind the proxy, leave `DIRECT` out of the script's answer for the inference endpoint, meaning your gateway URL or provider endpoint.